**Anthropic's retention commitments for features that store data**

Anthropic's retention commitments apply to Claude API features that necessarily require storage. There are three:

1. Only what is technically necessary for the feature to work is retained.
2. Retained data is purged on the shortest practical time to live (TTL).
3. Retained data is never used for model training without the customer's express permission.

Each feature's page documents what is held and, where a specific TTL applies, the retention duration.